**How to teach engineers to work with an AI coding assistant, following Stripe's method**

Stripe's developer infrastructure team found that its biggest challenge in adopting AI coding assistants, Claude Code among them, was educational rather than technical, according to Anthropic's case study on the company. These steps follow what that team did.

1. **Identify the mistaken expectation.** Stripe's engineers first approached the assistants as replacements rather than collaborators. Scott MacVicar, the team's lead, put it this way: "People think it is a replacement for themselves and then don't quite give it the right amount of context."

2. **Offer a better mental model.** The team asked engineers to picture a "new, capable engineer that knows all the programming languages but lacks business context, doesn't understand your codebase, and doesn't know the Stripe way of doing things."

3. **Turn the model into prompting habits.** Once they adopted this framing, Stripe's engineers learned to supply context in three ways: pointing to documentation, showing example code and explaining architectural patterns.

4. **Repeat the message through several channels.** Stripe used engineering all-hands presentations, dedicated training sessions and "hint buttons" placed strategically throughout its internal tools.

5. **Let teams teach one another.** Local examples proved more effective at Stripe than centralized training. Teams that discovered prompts that worked for their specific codebases shared those patterns within their own groups, and knowledge spread that way.

For MacVicar's team, this education work is as important as the tooling itself.